Picture a math tutoring app on the Claude API that streams its replies. The student first reads a summary of Claude's thinking, the reasoning that precedes a response, as the text comes in. Claude's answer appears after that. The app does not hold the summary back until it is complete, and it does not put the answer ahead of it. Anthropic's example for this sequence of a live summary followed by the answer is titled "Streaming thinking summaries".